**Worked Example: Matching Two Seller Requests to Skills in Order Management for Etsy**

Suppose a seller who embroiders names on items has added Order Management for Etsy, a plugin from the Claude marketplace. The plugin offers six skills, meaning named tasks that each have a stated purpose: add-tracking, check-personalization, month-summary, orders-to-ship, packing-list and where-is-my-order. The example matches two requests to the right skill using the descriptions in the plugin's listing.

**Request 1.** Before starting the day's embroidery, the seller writes in chat: "Look at the names in my open orders before I stitch them."

This is a job for check-personalization. The skill examines the personalization text in open Etsy orders before the items are made, and it looks for three kinds of problem: text that is missing, text that is unclear and text that is too long. Embroidering names is one of the cases the listing gives for it, along with engraving and printing them.

**Request 2.** Later the seller writes: "A buyer says the parcel is late and asks if it is lost. Help me reply."

Here where-is-my-order applies. It answers an Etsy buyer's question about where an order is, when it ships or whether it has been lost, using the real order status. Both parts of this request match its stated uses, since the seller has received a delivery question and wants a reply about a late parcel.